**One Claude review, ongoing reviews, or an end to them**

For a one-off review of a GitHub pull request, whatever trigger the repository uses, comment `@claude review`; the comment doesn't sign the pull request up for reviews on later pushes. To get a review now and another on each future push, write `@claude review always`. Posting `@claude review stop` switches those push-triggered reviews off again. All three comments control Code Review for Claude Code, which serves Team and Enterprise organizations that haven't enabled zero data retention.